A handler for the Claude API memory tool, meaning the application code that runs Claude's file operations, has to decide what happens when a write targets a file that is already there. It may overwrite the file, or it may refuse with `"Error: File {path} already exists"`; the refusal is the reference behavior, and both are valid. Plan for this case, because the tool description Claude reads says that the `create` command "creates or overwrites" a file.